When every destination an agent needs is known beforehand, a Claude Managed Agents (beta) cloud environment should list those hosts instead of opening the internet. Only a task whose sites are impossible to enumerate in advance calls for `unrestricted` networking. A developer in that position limits credentials to the ones the task needs and leaves sensitive files and secrets outside the sandbox. Monitoring the events of the session and switching the `bash` tool's permission policy to `auto` or `always_ask` are further steps to consider.